An event planner brings freelancers in to help with Zoom tasks for each conference and wants her app to add them at the start and take them off afterward. Her developer looks for the permissions that govern task collaborators.

Four of Zoom's classic OAuth scopes (named permissions granted to an app) apply, according to `classic-scopes.md` in the Zoom plugin of Anthropic's knowledge-work-plugins repository. For viewing, `tasks_collaborator:read` and `tasks_collaborator:read:admin` cover "Get collaborators of a task". The first is described in terms of a user's task collaborator information and the second in terms of the account's task collaborators. For changes, `tasks_collaborator:write` and `tasks_collaborator:write:admin` each cover "Add collaborators to a task" and "Remove collaborator from task". Either write scope lists both calls the planner needs, while showing the current helpers on a task requires one of the read scopes.